`$ARGUMENTS` is the placeholder that example-plugin's `example-command.md`, in anthropics/claude-plugins-official, uses in the Markdown body of its Claude Code slash command. It refers to the arguments that the user invoked the command with. The placeholder appears in this line of the file:

```
The user invoked this command with: $ARGUMENTS
```

The file's usage examples show the command called with one argument and with two:

```
/example-command my-argument
/example-command arg1 arg2
```